Before his company files on a new valve design, a mechanical engineer wants to know what similar inventions already exist, who owns them, and which earlier documents came up when those patents were examined.

The DeepIP connector for Claude covers each of these questions. DeepIP is an AI patent intelligence platform, and its listing in the Claude marketplace says the connector lets Claude run keyword searches for prior art, meaning earlier published work relevant to an invention. Claude can also search patents and assignees, the parties to whom patents are assigned, and retrieve the details of a patent. For the examination record, Claude can look up prosecution file histories from the USPTO (the United States Patent and Trademark Office) along with the cited prior art.

The engineer needs a DeepIP account, and he adds the DeepIP URL for his region as a custom connector in Claude before signing in.